When members have asked for a directory connector and are waiting on it, a single Claude API call both turns the connector on for the organization and grants approval to all of those waiting members. That call is `POST /v1/organizations/connector_requests/{directory_connector_id}/approve`, listed among the beta Organization endpoints as Approve Connector Request. It applies to the Connector Request for one directory connector.